**Runbook: resuming a Claude Managed Agents session paused at its budget**

Use this when an alert shows that an agent session with a spending cap has stopped making progress. The cap is measured in list cost, meaning the session's consumption priced at public list rates.

1. **Confirm the cause.** Look for status `idle` together with `stop_reason: budget_reached`. Do not decide by comparing numbers: the reported `list_cost` is rounded to the nearest cent, while enforcement works on exact amounts, so a figure equal to the cap does not prove that the session has paused.

2. **Do not rebuild anything.** The session is paused and has not been terminated. Its conversation history and its sandbox are intact.

3. **Skip the interrupt.** With all threads paused at the cap, `user.interrupt` is accepted and then ignored. It changes nothing, and you will not find it in the event list afterwards.

4. **Pick a new cap from `usage.list_cost`.** The new value has to be strictly greater than what the session has consumed, and consumption usually sits a fraction past the old cap at the moment of the pause. A small bump on the old `max_list_cost` can therefore fail with a 400: `budget.max_list_cost must be greater than the session's consumed list cost`. Since the reported figure may be off by up to half a cent either way, leave some margin above it.

5. **Update the budget.** The paused work resumes automatically once the cap is changed.

6. **Remove the budget only with the owner's agreement.** Updating the session with `budget: null` also resumes the work, and the `session.updated` event then shows `budget: null`, with no separate flag. This step cannot be undone, because a session whose budget was removed can never be given one again. Where any ceiling is still wanted, stay with step 5.